To detect when a Claude worker has finished examining a recipe app's unit-conversion code, a developer searches its replies for the word "done", and a worker that never says it keeps looping. Anthropic's orchestration mode example in Python gives each subagent a clear exit and a hard ceiling. The exit is a custom tool, `report_findings`: calling it ends the loop, and the tool's input is returned as formatted JSON. The ceiling is the constant `MAX_SUBAGENT_TURNS`.

```python
for _ in range(MAX_SUBAGENT_TURNS):
    ...  # request, then handle tool_use blocks
    # on report_findings:
    #     report = json.dumps(block.input, indent=2)
    if report is not None:
        return report
    messages.append({"role": "user", "content": tool_results})
return "(subagent hit the turn limit before finishing)"
```

The JSON holds a `summary` and a `findings` list whose items have `claim`, `evidence` and `severity`. A worker that exhausts its turns returns the turn-limit string, so the caller still receives a value.